The path `/v1/organizations/rate_limits` returns the limits that apply at the organization level on Claude Platform. Its coverage is the Messages API and the resources that support it. Other products fall outside that coverage, and Claude Managed Agents is one example whose limits don't appear in the response. The endpoint belongs to the Rate Limits API and is called with Admin API credentials.